Out of roughly 500 hackathon submissions, the Keep Thinking Prize went to an AI road appraisal tool made by a transport engineer in Kampala, as a Code with Claude session description reports. The engineer built the entry alone over 6 days, using Claude Code. That winning project was TARA, which produces a complete economic appraisal of a road from dashcam footage.